**Decision guide: which message should a slash command show?**

Authors of Claude Code slash commands can match a situation to a template in documentation-patterns.md, a reference in the plugin-dev plugin's command-development skill (Anthropic's claude-plugins-official repository on GitHub). In the tests below, `$1` is the command's first positional argument.

**Is the command complex, with subcommands?** The reference recommends adding a help subcommand. The template prints help text and exits before regular processing when this test matches:

```markdown
if [ "$1" = "help" ] || [ "$1" = "--help" ] || [ "$1" = "-h" ]; then
```

**Does `$1` select an operation, and is it empty?** Contextual help fits. After `if [ -z "$1" ]`, the template says that no operation was specified, lists the available operations with short descriptions, gives the usage line and examples, points to `/command help` and exits. Processing goes on only when an operation is present.

**Is `$1` a required argument such as a file path, and is it empty?** The helpful error message template uses the same `[ -z "$1" ]` test but reports "ERROR: Missing required argument". It names the argument, prints USAGE (`/validate [file-path]`) and an EXAMPLE, tells the user to try again and exits.

**Did a script fail?** Error recovery guidance applies. The template runs the script with the bash execution syntax and checks for a non-zero exit code:

```markdown
!`risky-operation.sh`

if [ $? -ne 0 ]; then
```

The failure message is divided into WHAT HAPPENED, WHAT THIS MEANS, RECOVERY STEPS and NEED HELP?. Under the final heading the template offers `/help troubleshooting` and the error code `ERR_OP_FAILED_001` for contacting support.